A warehouse-software vendor plans releases a year ahead and needs to know how long the Claude model behind its inventory assistant will stay available. Some customers run it on the Claude API and others on Amazon Bedrock.

Anthropic commits to earliest retirement dates for the platforms it operates:

| Model | Retirement not sooner than |
| :-- | :-- |
| Claude Fable 5.2 | November 9, 2027 |
| Claude Opus 5.6 | December 21, 2027 |
| Claude Sonnet 5.6 | December 21, 2027 |
| Claude Haiku 5.5 | October 7, 2027 |

Each date is a floor and not a scheduled shutdown day.

Partner-operated platforms set their own lifecycle dates. Amazon Bedrock does, and so does Claude Models on Google Cloud (Google managed). The vendor can use the table for its Claude API customers but must track Bedrock's own dates separately for the rest.